**Q: A colleague told me that once an Anthropic Workspace has a user profile attached, every inference request through it must name that profile. True?**

Your colleague is right. Every inference request through a Workspace that has a user profile must name that profile. You can check whether this applies to a given Workspace with the `anthropic_workspace` data source in the Anthropic Terraform provider. Its read-only `user_profile_id` attribute is a String holding the ID of the user profile attached to the Workspace, and it is null if the Workspace has none. A non-null value therefore identifies the profile that inference requests through that Workspace have to name.